**I've built chat agents where my own app kept the history and executed the tools. Do the Managed Agents chat quickstarts work the same way?**

They split the work differently. In the chat-app quickstarts for Claude Managed Agents (beta), which cover Vercel's Chat SDK, assistant-ui and CopilotKit (AG-UI), the chat framework renders the chat surface and a managed session runs the agent loop server-side. A session is a running agent instance within an environment, and here it takes on three jobs: it holds the transcript, it runs tools in a sandbox, and it streams events. The front end takes those streamed events and renders them for the user.